Terraform and Claude Tag settings are the two alternatives to calling the Bundle endpoints of the Claude Tag API (beta, Claude Enterprise organizations only). A Bundle is a named set of access for Claude in Slack, with optional instructions. Teams that already use Terraform can manage Claude Tag with Terraform. When the goal is to give Claude instructions for one Slack channel or one workspace, change Claude Tag settings instead of using a Bundle.